A freelance developer named Tomasz calls his new Claude Code plugin `claude-invoices`, runs the checker before publishing, and gets a failure he didn't expect:

```text
Plugin name "<name>" is reserved: it passes as one of Anthropic's own
```

The message comes from `claude plugin validate`, which checks that the `name` in `plugin.json` can't pass as an Anthropic plugin. It reports this error in three cases. The name starts with `claude-`, `anthropic-`, `anthropics-`, or `cc-plugin-`. The name is exactly `claude`, `anthropic`, `anthropics`, `claude-code`, or `claude-mods`. Or the name puts `official` beside `claude` or `anthropic`, as `official-claude-tools` does.

Capital letters or doubled hyphens won't get Tomasz past it, because the check ignores case and treats any run of separators as one. Renaming the plugin to `invoice-tools` avoids all three patterns.